# Sorting exercise: which of these URLs can be an Inference hooks endpoint?

With Inference hooks, a Claude Enterprise administrator enters one URL, and Anthropic sends its verdict requests there. The server behind that URL is the organization's AI security server. Eight candidates are judged below; treat `example.com` as a domain the organization controls.

| Candidate | Outcome | Reason |
| --- | --- | --- |
| `https://localhost/verdict` | Refused | `localhost` is not accepted as a host. |
| `https://[2001:db8::1]/verdict` | Refused | The host can't be an IPv6 address. |
| A name resolving to a private, loopback, or carrier-grade NAT address | Refused | These ranges are refused at connect time. |
| An ngrok address | Blocked | Anthropic's network policy blocks reverse-tunnel hosts. |
| `https://hooks.example.com:8000/verdict` | Unusable | The endpoint must be on port 443. |
| A host with a certificate from an internal CA | Unusable | The certificate must validate against the public CA trust store. |
| `https://example.com/hooks`, redirecting elsewhere | Unusable | The URL must be the final destination, with no redirects. |
| `https://hooks.example.com/team/v2/check` | Works | This assumes a public IPv4 address, a publicly trusted certificate, and a direct response. |

Two details about the winning candidate deserve attention.

First, the path `/team/v2/check` has no special meaning to Anthropic. No fixed suffix exists, so the request goes to the configured URL as written, and the server should route that exact path.

Second, the host may have IPv6 addresses in addition to IPv4. That is fine, but Anthropic uses the IPv4 address, so the server has to be reachable there. A host with no IPv4 address doesn't qualify.

In the access log of the working endpoint, Anthropic's calls show `User-Agent: anthropic-dlp/1`. They also carry `Content-Type: application/json`, `Accept-Encoding: identity`, and any custom request headers that the administrator configured.